**My coworker and I both hit a Foundry auth error in Claude Code, but the text differs. Mine says credentials are "managed by this environment." Same problem?**

You may well have the same error. In both `Microsoft Foundry authentication failed` and `Google Cloud authentication failed`, only the opening phrase stays fixed. The action hint in the middle changes with each person's setup, so identify the error by how it begins.

Your hint does change the remedy, though. When it says credentials are managed by this environment, the credential belongs to the app that launched Claude Code, and the normal fixes, such as rotating a key or checking IAM roles, don't apply to you. Retry the request, or contact your administrator.